**A string, an object and a list on one command line**

One Claude API request often mixes a plain string, a small object and an array, and the `ant` CLI handles all three with flags. This beta command creates an agent:

```bash
ant beta:agents create \
  --name "Research Agent" \
  --model '{id: claude-opus-5-6}' \
  --tool '{type: agent_toolset_20260401}'
```

The string goes directly to `--name`. The object given to `--model` leaves its key and value unquoted, which the relaxed YAML-like syntax allows; strict JSON is equally valid. A second `--tool` would append a second array element, and `--event` grows its array the same way.